**Where do I see my skills? The Claude desktop app has no "Skills" entry where my coworker said it would be.**

In the Claude desktop app, select **Customize** in the sidebar and then **Skills**. If your sidebar shows **Plugins** instead, select that. In claude.ai, your list lives at claude.ai/customize/skills/yours. Those two places, claude.ai and the desktop app, are where you find skills, turn them on, and use them. Skills are the directories of instructions, scripts, and resources that Claude loads for specific tasks.